**Q: Another department says our company already runs self-hosted Claude Managed Agents. Do I have to request it again for myself?**

Maybe not. Access to self-hosted Claude Managed Agents is requested by contacting your Anthropic account team, and a Claude Console organization may already have it. If you are a member of an organization that has access, sign in to the Claude Console at https://platform.claude.com and switch to that organization.

So start by asking the other department which Claude Console organization they use, and whether you belong to it. If none of your organizations has access, the route is a request through the Anthropic account team.